**Q: Suppose the agent calls a custom tool that nothing on my side implements. The self-hosted worker returns an error and the agent carries on, I assume?**

That assumption is wrong. In Claude Managed Agents (beta), a self-hosted sandbox worker answers only the tools registered with it, so it sends no reply for a tool it doesn't have. When a custom tool is declared on the agent and no worker or client serves it, the session pauses with a `requires_action` stop reason.

The session stays paused until something posts the result, which is the `user.custom_tool_result` event matching the agent's `agent.custom_tool_use` event. To avoid the pause, make sure each declared custom tool is either registered with the worker under the same `name` or served by a client of yours.